Six deliverables close out a round of SOX 404 control testing support from Claude. The first four are the selected area's control matrix, sample selections with their methodology documented, workpaper templates with test steps already filled in, and a template for documenting results. A framework for evaluating deficiencies comes fifth and applies if exceptions are identified, followed by suggested remediation actions for any deficiencies noted. This list is step 7, Output, of the sox-testing skill in the finance plugin of Anthropic's knowledge-work-plugins GitHub repository, which does not provide audit or legal advice.